Storing a secret in a vault, instead of dropping it into the sandbox as a file, does not make every secret suitable for an agent. In Claude Managed Agents (beta), one kind of credential stays away from the agent however it would be delivered and whatever environment the session uses, whether networking is `limited` or `unrestricted`. The credential to withhold is any API key or access token for the Claude API itself.